**Cloud scheduled tasks and web page requests**

Cloud scheduled tasks in Claude Code were improved in version 2.1.340 for one specific case. During a task, Claude may ask to open a web page. If nobody answers that request, Claude now searches for the page instead. The changelog lists this among the release's improvements.